**I just did a Claude call in PHP with `maxTokens`. Same spelling in Ruby, I take it?**

Ruby uses snake_case, so the argument is `max_tokens`. With the Anthropic Ruby SDK, you make a client with `Anthropic::Client.new` and send a Messages API request through `client.messages.create`, passing `model`, `max_tokens` and `messages` as keywords:

```ruby
require "anthropic"

client = Anthropic::Client.new

message = client.messages.create(
  model: Anthropic::Model::CLAUDE_OPUS_5_6,
  max_tokens: 1000,
  messages: [
    {role: "user", content: "Give me a one-line summary of photosynthesis."}
  ]
)
```

Each entry in `messages` is a hash with a `role` and `content`. The constant `Anthropic::Model::CLAUDE_OPUS_5_6` stands for the `claude-opus-5-6` model.